**What does a version-locked custom Skill look like in a Claude Messages API request? Python, and our settings live in YAML.**

Put the version ID in the Skill's `version` field and pass this value as `container` to `client.messages.create` in the Python SDK, along with the code execution tool:

```python
container = {
    "skills": [
        {
            "type": "custom",
            "skill_id": "skill_01AbCdEfGhIjKlMnOpQrStUv",
            "version": "skver_01AbCdEfGhIjKlMnOpQrStUv",
        }
    ]
}
```

There are two places to obtain the ID: the response you get when creating a version of the Agent Skill, and the List Skill Versions API. For your YAML file, wrap the value in quotes. A version ID is always a string, even one that looks numeric, and the same quoting rule applies to JSON.